Before showing a prototype to her manager, QA engineer Sofia wants a quick check that a broad question and a narrow question really go to different search back ends. She also needs the answer as text to display.

The Claude Cookbook notebook "RouterQuery engine" (March 1, 2024) ran this kind of test in Python on a LlamaIndex `RouterQueryEngine`, an engine that passes each query to one of its tools, using Claude Opus 5.5 and a Paul Graham essay. Its tool list was `[summary_tool, vector_tool]`.

```python
response = query_engine.query("What is the summary of the document?")
print(response.response)

response = query_engine.query("What did Paul Graham do growing up?")
print(response.response)
```

The first question went to query engine 0, the summary tool. The second went to query engine 1, the vector tool. Each answer's text is in `response.response`. Sofia writes a similar pair of questions for her own documents.